Personal Finance is a Claude feature, in beta on Pro, Max, and Ultra plans in the US only, that links a person's bank, credit card, loan, and investment accounts to Claude. With accounts linked, the user sees balances and spending together on one page and can ask Claude questions about their own money. Access is read-only, so Personal Finance can't move, manage, or invest money. It helps people understand their finances and isn't designed to give investment advice.